# Decision guide: getting Zoom recordings into Amazon S3

Two routes bring Zoom recordings into an S3 bucket, and the BYOS guide in the Zoom plugin for Claude compares them. The product in use settles the first choice.

**Are the recordings from Zoom Meetings?** Then the route is the Recording Download Pipeline, because Bring Your Own Storage (BYOS) works only with the Video SDK.

**Are they from the Zoom Video SDK?** Then BYOS is an option. The guide sets out the differences as follows:

| Aspect | BYOS | Recording Download Pipeline |
|---|---|---|
| Who moves the files | Zoom writes directly to your S3 | You download from Zoom and upload to S3 |
| When | During recording | After the recording completes |
| What you run | An S3 bucket plus credentials | A webhook server plus download code |
| Bandwidth cost | None | You pay for the download |

**Does the account qualify for BYOS?** It must be a Video SDK account with the Cloud Recording add-on plan, which Universal Credit plans already include. An AWS account with administrator access is also required, along with an S3 bucket created as private with "Block all public access" turned on.

**Which authentication method?** A team that wants the simpler setup uses AWS Access Key, entering an Access Key ID and Access Secret Key that Zoom then encrypts. A team that wants the more secure setup uses Cross Account Access, in which Zoom works through an IAM role in the customer's AWS account.